**Q: PHP dev, first week with Claude. Where do the SDK's error classes live, and do they end in Error or Exception?**

They end in `Exception`, and they sit in their own namespace, `Anthropic\Core\Exceptions`. A rate limit error from the Claude API is written in full as `Anthropic\Core\Exceptions\RateLimitException`.

The Anthropic PHP SDK defines `BadRequestException` for 400, `AuthenticationException` for 401, `PermissionDeniedException` for 403, `NotFoundException` for 404, `UnprocessableEntityException` for 422, `RateLimitException` for 429 and `InternalServerException` for statuses of 500 and up. When the failure happens at the network level, you get `APIConnectionException`. Two base classes complete the set: `APIStatusException` and `APIException`. Catch these classes instead of comparing error message text.